Two developers on a weather-briefing service test prompts from the terminal with the `ant` CLI. Both exported the same settings:

```bash
export ANTHROPIC_GOOGLE_CLOUD_PROJECT="my-project-id"
export ANTHROPIC_GOOGLE_CLOUD_WORKSPACE_ID="wrkspc_01AbCdEf23GhIj"
```

One gets an authentication error. The other gets answers, yet her requests aren't going through Google Cloud at all.

An outdated CLI can explain both symptoms. A version of `ant` that lacks support for Claude Models on Google Cloud (Anthropic managed), the Anthropic-run Claude API reached through a Google Cloud project, ignores the `ANTHROPIC_GOOGLE_CLOUD_*` variables. It then does one of two things: it sends the request to the Claude API using some other credential that the developer has set up, or it fails with an authentication error. A successful reply therefore doesn't show which route the request took. Both developers install or update the `ant` CLI to the latest version.